**Q: I'm new to all this and a bit nervous. How careful should I be about what I let Claude touch on my computer?**

Fairly careful, by Anthropic's own advice. The company says computer use in Claude Cowork and Claude Code, which lets Claude operate your browser, mouse, keyboard and screen, is still early compared to Claude's ability to code or interact with text. It warns that Claude can make mistakes and that, while it keeps improving its safeguards, threats are constantly evolving. Anthropic gives two recommendations: start with the apps you trust, and don't work with sensitive data. For this same reason, some apps are off-limits by default.